**What `drop_block_probe.py` cannot replay**

`drop_block_probe.py`, the Python probe that resends captured request bodies to detect preserved-thinking drops, does not handle captures taken on Amazon Bedrock or Google Cloud Vertex AI. A drop is a `thinking` block discarded because earlier history changed, on a model such as Claude Sonnet 5.5. For those two platforms the measurement moves to the account's own client: run it, then read the `input_transformations` array in the responses it receives.